The Gusto plugin for Claude, according to its Claude marketplace listing, supports three activities on a user's Gusto data. Users can ask questions in natural language, build custom reports, and create charts, with the aim of uncovering trends and insights. The listing adds that this happens with "no exports or tool-switching required," meaning the data does not have to be exported first and the user does not have to move to another tool.